**From setup needs to policy names for an EFS bucket on Google Cloud**

An Enterprise Frontier Safeguards bucket (EFS is a Claude Platform beta) is encrypted with an `HSM` Cloud KMS key, so `constraints/cloudkms.allowedProtectionLevels` must permit `HSM`. The region chosen for the bucket has to be acceptable under `constraints/gcp.resourceLocations`. A value of 0 must be permitted by `constraints/storage.softDeletePolicySeconds`, and the project itself must be permitted by `constraints/gcp.restrictCmekCryptoKeyProjects`. One more Google Cloud organization policy is handled differently from those four: it must not apply to the project at all, and its name is `constraints/storage.retentionPolicySeconds`.